Someone switching from another AI assistant to Claude doesn't have to rebuild their context from nothing, and someone leaving Claude or wanting a safety copy can take their memory with them. Both needs are met by Claude's memory import and export. The import side pulls in memories from other AI providers; it is experimental and isn't currently offered to Enterprise organizations on the legacy memory experience. The export side copies Claude's memory out for backup or for migration to a different AI service.